**`content_block_stop` and its place in the stream**

`content_block_stop` is the stream event that closes a content block when partial messages are enabled in the Claude Agent SDK. It is not the first sign that the block is done. The complete `AssistantMessage` for that block arrives ahead of it, directly after the block's `content_block_delta` events. The ordering is the same for text blocks and `tool_use` blocks:

```text
StreamEvent (content_block_delta)
AssistantMessage
StreamEvent (content_block_stop)
```